**Self-check: true or false on Claude Managed Agents availability**

Each statement below concerns agent configurations, the reusable and versioned definitions (model, system prompt, tools, MCP servers, skills) that sessions in Claude Managed Agents reference by ID. Decide first, then read the answer.

**1. "Only the newest models have agent configurations in beta; with an older one such as `claude-sonnet-4-6` they are standard."**
False. The beta status holds on every model, old or new.

**2. "A developer must use the Claude API directly to define an agent."**
False. Three more platforms support the feature: Amazon Bedrock, Claude Platform on AWS, and Claude Models on Google Cloud (Anthropic managed). On all four, the status is Beta and the coverage is all models.

**3. "Agent setup behaves identically on each of those platforms."**
False. On Amazon Bedrock, some parts of agent setup work differently.

**4. "A beta header opens up functionality that isn't yet in the standard API."**
True. That is the purpose of beta headers on Claude Platform: they give early access to experimental features and to new model capabilities. The one for Managed Agents is `managed-agents-2026-04-01`.

**5. "Managed Agents as a whole is not eligible for HIPAA, but an individual sub-feature may be."**
False. The first half is right and the second is wrong. No Managed Agents sub-feature is eligible for HIPAA.

**6. "Changing an agent's `model` field is a way to leave the beta."**
False, for the same reason as statement 1. Whichever Claude model powers the agent, its configuration remains a beta feature.